**Start, activate, call, end: a parent span for Anthropic Java SDK calls**

Giving Claude API calls a parent span of your own takes four moves in Java. Start an OpenTelemetry span under a name that describes the work, make it the active span, call the Anthropic SDK while it is active, and end it whether or not the call throws. These map to `startSpan()`, `makeCurrent()`, the body of the `try` block, and `span.end()` in `finally`.

```java
Span span = tracer.spanBuilder("summarize_issues").startSpan();
try (Scope scope = span.makeCurrent()) {
    var message = client.messages().create(params, requestOptions);
} finally {
    span.end();
}
```